The branded custom in-meeting experience is Scenario 3 among the iOS scenarios in the Meeting SDK skill of the partner-built Zoom plugin, which lives in Anthropic's knowledge-work-plugins repository. The app begins from a baseline of parity with the default UI. It then adds custom UI modules for selected controls and views. A fallback path is maintained for cases where advanced features regress after an SDK update.